The Claude app in Slack, installed for Claude Tag, responds when someone @-mentions it. A mention is not the only trigger, however. Claude may also respond to other messages that it judges warrant a reply. Its reading and posting remain limited to direct messages and to the channels it has been added to.